A regional theater receives new-play submissions in batches of ten, and its reading assistant has two problems. It handles the scripts one after another, which is slow, and the full text of every script piles up in the context where the final ranking gets written.

Switching to a multiagent session in Claude Managed Agents (beta) addresses both. A coordinator agent delegates each script to a subagent, which runs in its own thread, an isolated event stream that starts with a fresh context window. The threads run in parallel in the same container. Only each subagent's report comes back, so the coordinator holds ten reader's reports instead of ten plays, and its context stays small.

A roster of `{"type": "self"}` in the agent's `multiagent` block is enough to begin. For hundreds of scripts, a dynamic workflow run handles the load better than a roster.